**Did Jeff Rubin's first Claude practice exam at Syracuse improve grades much?**

Hardly at all, by his own account. Jeff Rubin, Syracuse University's Chief Digital Officer and a longtime instructor there, built a Claude-based practice exam for his class with 20 multiple-choice questions. When he checked the data, he said, the results were actually bad: using it barely moved scores, maybe a point above average. He then consulted experts at Syracuse's School of Education, who told him he wasn't doing it right. Multiple choice wasn't testing recall, they said, and students were clicking through answers without really engaging with the material.